"Log Webhook Activity" is the fourth best practice in the Zoom plugin's Team Chat webhook guide, from the partner-built plugin in Anthropic's knowledge-work-plugins repository. For every webhook that Zoom posts, the example writes the event name, followed by an ISO timestamp and the account and user identifiers taken from the payload:

```javascript
app.post('/webhook', (req, res) => {
  const { event, payload } = req.body;
  
  console.log(`[Webhook] ${event}`, {
    timestamp: new Date().toISOString(),
    accountId: payload.accountId,
    userId: payload.userId
  });
  
  // ... handle event
});
```